Code Mode, an experimental Claude Code feature in which Claude makes tool calls from JavaScript, runs only in an interactive `claude` session in a terminal. It requires the native build of Claude Code, and on Windows it also requires that Git for Windows is installed. Code Mode doesn't work with the VS Code panel, the Desktop app, or cloud sessions.